A developer building a help-desk chatbot wants Claude to look up customer orders through a tool server that a partner company already hosts. Her first plan is to write a small program that opens a connection to the partner's server and passes tool calls back and forth between it and Claude.

The partner's server speaks the Model Context Protocol (MCP), so Claude Platform's MCP connector fits. This beta feature connects to remote MCP servers directly from the Messages API, and the developer does not need to implement a separate MCP client. She describes the server in the request's `mcp_servers` array, adds a matching `mcp_toolset` entry to `tools`, and Claude can then reach the server's tools through the Messages API. The server must be publicly exposed through HTTP.